Gus, a landscape designer on the Pro plan, wants to bring his saved context from another AI assistant into Claude. His Settings show Memory under Capabilities, which means he has Claude's legacy memory experience, the older version that a small number of users still have. A "Generate memory from chat history" setting is the other sign.

Legacy users can start the memory import in two ways. One is to go to Settings > Your Claude (or Settings > Capabilities in the older Settings layout), find the Memory section and select "Import." The other is to click "Get started" on the "Import memory to Claude" card on the home screen. The flow then shows the recommended export prompt and a text box for the results.

Memory imports aren't currently available for Enterprise plans on the legacy memory experience, and they remain experimental.